**Claude Gateway Terraform module for Cloud Run: no public-ingress option**

The Claude Gateway Terraform module for Cloud Run, an example in the anthropics/claude-code repository, provides no option for public ingress. Its README gives the reason: the `/login` command in Claude Code rejects any gateway host that resolves to a public address. A gateway exposed to the public internet therefore could not serve its clients, and the module defaults to internal-only ingress, with no public URL.